**Troubleshooting computer use in Claude Desktop (Cowork and Claude Code)**

Computer use is the beta feature that lets Claude control apps through your screen in Claude Cowork and Claude Code, in the Claude Desktop app for macOS and Windows. These entries cover common setup and performance problems.

**Symptom: Settings > Capabilities has no Computer use section.**
The setting has a second possible location. Open Settings > System and look under This computer. In either place, the control to switch on is the **Enable computer use** toggle. Also confirm that the app is current, because setup starts from the newest Claude Desktop release, which you can download or update at claude.com/download.

**Symptom: you are on a Team or Enterprise plan and want to use the feature.**
Those plans don't include computer use at this time. Access is limited to Pro, Max, and Ultra plans.

**Symptom: a task runs, but it takes a long time.**
Slowness is a known limitation of screen interaction. Claude needs more time when it works through the screen than when it uses a connector, which is a direct integration with a service like Google Drive or Slack. If a tool you use often has a connector, set it up so that Cowork can take that faster path.

**Symptom: a complex task fails partway.**
Computer use may struggle with complex multi-step workflows, and such tasks sometimes need a second try.

**Symptom: something else behaves unexpectedly.**
Send a report through the in-app feedback button. Anthropic is sharing computer use at an early stage because real usage is what makes this kind of capability better.